For a year, a community theater barely touched the Claude API organization that a board member had opened. Now a volunteer is using it to draft program notes for the whole season, and rate limit errors arrive well before the standard published figures say they should.

An old organization can still have little history. New organizations and those with limited usage history may start in the Evaluation tier, a usage tier whose limits sit below the standard ones while account history is established. Anthropic uses these starting limits as part of preventing fraud and abuse, and they increase automatically as the organization builds usage history.

The volunteer can read the theater's actual tier and current limits at `platform.claude.com/spending/rate-limits` in the Claude Console, then pace the program-note batch to those numbers instead of the standard ones.